**EFS bucket-to-organization tie**

Under Enterprise Frontier Safeguards (EFS), a beta on Claude Platform, your storage bucket becomes tied to an organization once one of that organization's workspaces uses it. Treat this tie as permanent. Before you save a workspace's storage selection in the Claude Console, confirm that you have picked the intended bucket and that you are working in the intended organization.